A crash of Claude Code's research preview fullscreen renderer is sometimes followed by no failed-start message at all: not the line saying the renderer didn't finish starting last time, and not the one saying it has repeatedly failed to start. The prompt for fullscreen also stays away for as long as the same Claude Code version is installed. Both effects occur when the crashed session was the relaunch triggered by accepting the fullscreen startup dialog.